An optional or nullable field is the right schema choice on Claude Opus 5.6 whenever the source text might lack the value. With structured outputs or strict tool use, a required value that is missing from the text can lead the model to make one up or fail to match the schema, and a retry might not help. If the prompt asks for `null`, the schema must allow it, using `anyOf` in place of `nullable`:

```json
{"anyOf": [{"type": "string"}, {"type": "null"}]}
```

The first entry is the field's original schema.